To inspect an organization's OpenTelemetry destination from a shell against the Claude API host, set `DESTINATION_ID` to the destination's `tdst_...` ID and `ANTHROPIC_API_KEY` to the key, then run this request:

```bash
curl https://api.anthropic.com/v1/organizations/telemetry_destinations/$DESTINATION_ID \
    -H 'anthropic-version: 2026-10-21' \
    -H "Authorization: Bearer $ANTHROPIC_API_KEY"
```

Authentication here uses `Authorization: Bearer` with the key. The request is a GET to the endpoint named Retrieve a Telemetry Destination, and it returns a `TelemetryDestination` object.